**What a match on `sub` does in Sign in with Claude**

The `sub` claim sits in the ID token, the signed JSON Web Token that Anthropic issues about a user during Sign in with Claude. After validating that token, your back end queries its accounts for the `sub` value, leaving the email address out of this lookup. A hit means that the person has signed in this way before, so your back end starts its own session for them. Sign in with Claude is a Beta Service, and its endpoints, parameters and behavior can change during the beta.